Testing his chart widget late at night, Oren sees a solid white box sitting in an otherwise dark conversation. He maintains a remote MCP app for a running club and wants the widget to match its surroundings before he submits it to the Claude connector directory.

The directory checklist in the `build-mcp-app` skill (`mcp-server-dev` plugin, anthropics/claude-plugins-official) lists three theming requirements, and it treats theming as a hard review criterion. The first is a transparent page background:

```css
html, body { background: transparent }
```

The second is a meta tag that declares both color schemes:

```html
<meta name="color-scheme" content="light dark">
```

The third is to adopt the CSS tokens of the host, the application that displays the widget, via `applyHostStyleVariables`. Oren removes his hard-coded white background and adds all three.